"My project folders stopped working, and I can't start a conversation either," a copywriter tells the help desk at a publishing house. The technician, Mei, suspects that one switch is behind both complaints.

She can check with the Compliance API by calling `GET /v1/compliance/organizations/{organization_id}/settings` with the organization's UUID. The boolean `chat_enabled`, labeled "Chat" in organization settings, reports whether members can use chat, and the same setting also controls whether they can use projects outside Cowork. A false value would therefore explain both symptoms. A separate boolean, `chat_cowork_unified_enabled` ("Chat and Cowork unified"), reports whether unified Chat and Cowork is on. The endpoint returns the enforced state after all policies are applied, which may differ from what the admin console shows as configured, and it does not reflect limits from a member's role.